A Python program that wants schema-validated JSON from a Claude Agent SDK agent imports three names from `claude_agent_sdk`, runs the agent inside an async function, and loops over the messages with `async for`:

```python
from claude_agent_sdk import query, ClaudeAgentOptions, ResultMessage


async def research(schema):
    async for message in query(
        prompt="Research Anthropic and provide key company information",
        options=ClaudeAgentOptions(
            output_format={"type": "json_schema", "schema": schema}
        ),
    ):
        ...  # look for the ResultMessage here
```

Here `schema` is a JSON Schema dictionary. It reaches the SDK through the `output_format` argument of `ClaudeAgentOptions`. Because a single-shot `query()` raises after an error result, the loop belongs inside `try`/`except` in real code.